**Which of my credentials is this session using?**

Bao does consulting work and switches between a personal login, a token and a client's API key. He submits a report through Claude Code's `/share` dialog and sees:

```text
Couldn't send feedback: the server did not accept the credentials this session uses
```

He can't remember which credential is active in this terminal and starts digging through his shell configuration.

A Claude Code command answers the question faster. This wording means the credentials were refused, as does the related ending `: the sign-in this session uses is not allowed to send feedback`. Running `/status` at the Claude Code prompt shows which login, token, or API key the session sends. Bao then knows which credential was turned away. Since the feedback service never confirmed his report, he should treat it as not received.